# From Banner to Decision Tree: The Order of a Clinic Memo

The memo skill in the legal-clinic plugin of Anthropic's claude-for-legal GitHub repository, invoked with `/legal-clinic:memo`, gives Claude a template for a Case Analysis Memo. Read from top to bottom, the main parts proceed in this sequence.

**First, the banner.** Before any case content, the reader meets this text:

```
AI-ASSISTED SCAFFOLD — THE ANALYSIS IS YOURS TO WRITE
Every [RESEARCH NEEDED] and [STUDENT ANALYSIS] block is a prompt, not
a placeholder to delete. The thinking happens when you fill them in.
```

**Second, the Bottom line.** It takes one of three forms: take the case, decline because of X, or need more info on Y along with a next step.

**Third, Issues Presented,** a numbered list of the legal issues stated as questions.

**Fourth, the IRAC blocks.** IRAC stands for Issue, Rule, Application and Conclusion, and the Rule/Application/Conclusion block repeats for each issue.

**Fifth, Strengths, Weaknesses and Open Questions.** These come from Step 3 of the workflow, which directs Claude to place them in a separate section after the IRAC blocks.

**Sixth, the Research gaps summary,** followed by notices about what the memo is not and about citation handling.

**Last, the next-steps decision tree.** The skill tells Claude to end with the tree described in the `## Outputs` part of CLAUDE.md and to tailor the options to the work just done. Five branches serve as defaults: draft the X, escalate, get more facts, watch and wait, and something else. They are a place to start, not a lock-in. As the skill puts it, "The tree is the output; the lawyer picks."